When Claude reasons before answering in the Messages API, the response can hold more than answer text. The additional content can arrive in a stream, involves summaries and signatures, and is returned unchanged to continue the conversation. In the Python SDK, with `first` as an earlier result of `client.messages.create` and `messages` as the conversation list, appending the whole content sends it back:

```python
messages.append({"role": "assistant", "content": first.content})
```

Those extra pieces come in two forms, called thinking blocks and redacted thinking blocks.